The anthropics/anthropic-sdk-ruby REVIEW.md, which guides code review for the Anthropic SDK for Ruby, sets casing rules for new hand-written public names, parameters and options. In PascalCase and camelCase, an initialism must be in capitals, as in `APIKey` and `UserID`, unless it starts a camelCase name. A product name that isn't an initialism must keep its capitals, as in `GitLab`. A word in the wrong case is reported as Important, unless the name overrides or implements an existing one, or is the same option on another client.